To spot declined requests, a locksmith training app scans Claude's replies for phrases such as "I can't help". The list keeps growing, and ordinary answers occasionally trip it.

The Claude API marks a refusal in the response itself, through the stop reason, which is the field that says why the response ended. In the Claude Java SDK, compare `stopReason()` with `Optional.of(StopReason.REFUSAL)`:

```java
if (response.stopReason().equals(Optional.of(StopReason.REFUSAL))) {
    response.stopDetails().ifPresent(details -> {
        // structured refusal information is available here
    });
}
```

The constant has to be wrapped in `Optional.of(...)` for the comparison, because the stop reason arrives as an `Optional`. `StopReason` belongs to `com.anthropic.models.messages`. When the check is true, the response also carries structured refusal information in `stopDetails()`, so the training app can delete its phrase list and read the details from there.